Since a bicycle manufacturer's parts-checking service went onto the public internet, its developer has been unsure which incoming calls are real. The service approves or rejects staff prompts to Claude, and it answers anyone who knows the address.

When such a service acts as the AI security server for Inference hooks, the Claude Enterprise feature that holds prompts and tool calls for an allow or deny verdict, signature verification is part of building it. Requests arrive signed, and the server verifies them.

The signing secret comes from **Request signing** in the Inference hooks settings. **Generate secret** creates the first one, and **Rotate secret** replaces it. A rotated secret is revealed once, the old one can't be retrieved, and no request carries both signatures, so there is no overlap period. Requests signed with the previous secret can still arrive briefly after rotation, and the server has to handle that switchover.